To add people to a Zoom IM directory group, remove one of them, or see who belongs to it, a Zoom integration calls three membership endpoints under Team Chat. Per the granular OAuth scopes reference bundled with the Zoom plugin in Anthropic's knowledge-work-plugins repository, each endpoint has two listed scopes, one ending in `:admin` and one ending in `:master`:

```
contact_group:write:member:admin        contact_group:write:member:master
contact_group:delete:member:admin       contact_group:delete:member:master
contact_group:read:list_members:admin   contact_group:read:list_members:master
```

The rows correspond to adding members, deleting a member and listing members.